**Q: Claude Code prompts before it `rm`s anything critical, so my filesystem is effectively sandboxed, correct?**

It isn't. The approval requirement is a permission gate, not a sandbox. Its scope is specific: with the permission mode set to `default`, Claude Code needs approval for an `rm` or `rmdir` command that it recognizes as removing your working directory or another critical path, and a matching allow rule doesn't skip that step. The gate also has an exception, since under the sandbox's auto-allow mode some critical-path removals in inline scripts run without the approval. To control what the agent can write, use filesystem controls rather than counting on this prompt.